**Availability of Cowork's built-in browser**

Cowork's built-in browser, which lets Claude check pages and fill forms without borrowing the user's Chrome browser, is in the Claude desktop app. When Anthropic announced it, the browser was rolling out to Pro, Max, Ultra and Team. Enterprise works differently: Enterprise admins turn the browser on for their organization.